**I assumed whatever I send in `text` when firing a Claude Code routine becomes a normal user message that Claude follows. Is that right?**

No. With cloud scheduled tasks in Claude Code (the current name for routines, in research preview), the `text` value you POST to a task's `/fire` endpoint is never delivered as a bare message. It comes in enclosed in a `<routine-fire-payload>` block. That block marks the content as untrusted data and tells Claude not to follow instructions found inside, unless the task's own saved prompt says to do so.

Using the browser doesn't change this. Text that you supply with **Run now** in the web UI gets the same `<routine-fire-payload>` wrapping as text sent through the API.